A developer at a recruiting-software company is downgrading a staffing agency while keeping its account. She has searched for a dedicated call that switches off Enterprise Frontier Safeguards (EFS) eligibility on Claude Platform and keeps landing on instructions about zero data retention (ZDR).

Those instructions are the right ones. One eligibility mark on the user profile covers both EFS and ZDR, and the API request that removes the mark for ZDR is the same request used for EFS. For a one-off change, she can instead open the agency's user profile in the Claude Console and turn off **EFS eligible**.

Order matters with either route: the agency's traffic moves off EFS first, and the mark comes off afterward. If the agency were going to be served with ZDR, she would keep the mark.